A systems administrator uses a compact keyboard on which the arrow keys sit behind a function layer. Each time she adjusts how hard her coding assistant works, she has to reach for an awkward key combination, and she would rather use keys of her own choosing.

Claude Code 2.1.284 made this possible by adding three keybinding actions for the slider that the `/effort` command shows: `effortSlider:decreaseEffort`, `increaseEffort` and `toggleUltracode`. A keybinding action is a named operation that can be assigned to a key. With these actions, the slider's arrow keys and its Tab key can be rebound in `keybindings.json`.

The third action concerns Ultracode, which the same release turned into its own toggle in `/effort`, switched with Tab. She assigns the three actions to comfortable keys in `keybindings.json`.